While reviewing a pull request for a school district's Model Context Protocol (MCP) server, Kenji notices that the project's TypeScript type refuses a result schema describing a list of class rosters. The type insists that every result schema be an object type.

That type follows the earlier MCP definition of `outputSchema`, the optional schema for a tool's results. It required `type: "object"` and otherwise allowed only `properties` and `required`. MCP proposal SEP-2106 (created 2026-01-06, status Final) defines it in TypeScript this way instead:

```typescript
outputSchema?: {
  $schema?: string;
  [key: string]: unknown;
};
```

The field stays optional, gains an optional `$schema` string, drops the fixed `type`, and accepts any other key. Kenji suggests adopting this shape so that `"type": "array"` fits. For binding requirements he points his colleague to the current MCP specification and changelog, because SEP-2106 only records the design as accepted.